A developer building an internal viewer for incoming quote requests needs to know which columns to show for gaps, contradictions and capability problems. The worked example in the intake form contract of the claude-for-manufacturing plugin shows the shape of each.

A `missing_register` row, for something never stated, has `line_no`, `field`, `why_it_matters` and `should_have_come_from`. An `ambiguous_register` row, for something stated contradictorily, has `line_no`, `field`, `values_found` (each value with its own `source_ref`) and `why_it_matters`. The two stay separate because a gap needs a question to the customer, while a contradiction needs a decision. A `constraint_violations` entry has four fields:

```yaml
constraint_violations:
  - constraint: "true position on 3-axis milling"
    requested: "0.0005 in"
    plant_capability: "0.002 in demonstrated"
    source: "## Plant context, site Fairview capability"
```